**Q: I edited a Bundle's domain entry and the Claude Tag API answered `domain_already_exists`. Since an identical entry is there already, am I done?**

Not necessarily. The update was refused with status `409`, so the entry that you tried to change still allows or blocks whatever it did before. The Claude Tag API (beta, available to Claude Enterprise organizations only) refused it because another entry in the Bundle has the same `match` and `action` as your update. You can find that other entry's ID in `error.details.domain_id`.

Decide whether the existing entry replaces the one you were editing. If it does, delete the entry that you tried to update, because its old allow or block behavior is still in place.